Chat and Cowork unified accounts for most of the extra web searches that appeared in Claude Enterprise usage data for November 17, 2026 (UTC) onward. The increase came from a fix announced on November 23, 2026: previously, not every search tool that Claude uses in chats was being counted. Numbers already pulled for those days can therefore change, while earlier days keep their old values. The field concerned is the top-level `web_search_count` of List User Activity in the Claude Enterprise Analytics API.